**A gateway in front of a cloud provider**

A gateway placed in front of a cloud provider can follow a Claude Code background session, for that running process alone and with nothing saved to disk. Your shell must select the provider and export the gateway endpoint with its auth-bypass flag. Forwarding, which includes `ANTHROPIC_CUSTOM_HEADERS`, follows the `ANTHROPIC_BASE_URL` rules: the supervisor that restarts sessions came from a shell with the same gateway, and you background your session (`←` or `/background`) or dispatch, wake, or `claude respawn` one in your current directory. One such set is `CLAUDE_CODE_USE_VERTEX=1`, `ANTHROPIC_VERTEX_BASE_URL`, and `CLAUDE_CODE_SKIP_VERTEX_AUTH=1`. Agent view, which manages these sessions, is a research preview.